Four Zoom APIs appear under the classic OAuth scope `chat:write` but not under its admin counterpart: Move shared space channels, Delete a chat file, Perform operations on the message of channel, and List pinned history messages of channel. The admin version still handles custom emojis and shared spaces, including creation, deletion, settings, membership, administrator promotion and demotion, and ownership transfer. The Zoom plugin in Anthropic's knowledge-work-plugins repository records this shorter "Manage Chat Message Info" scope as `chat:write:admin`.